**Is it OK to cache the `request_uri` from Claude's OAuth PAR endpoint and reuse it whenever the user clicks "Connect"?**

No. The `request_uri` that a pushed authorization request (PAR) returns is single use and lasts 10 minutes. Once it has expired or been used, `auth.claude.com` displays an error page and doesn't redirect the browser. Your redirect URI receives nothing, so don't expect an `error` parameter on your callback to tell you about it.

Recovery means starting again: send a new pushed authorization request to `https://auth.claude.com/v1/oauth/par` and use the new `request_uri` it returns. Making a fresh request each time the user clicks "Connect" avoids handing out a stale one. This applies to Claude Platform OAuth in beta, where behavior can change.